**Q: How much text can a skill have and still pass skill scanning in Claude Desktop? Third-party deployment, custom model names.**

For third-party deployments, Claude Desktop v18.35363.2 (2026-12-04) changed skill scanning to accept just under 1 MB of text, whether it sits in one file or several. That size applies when your model list has Claude Opus 5.5 or Claude Sonnet 5.5.

Two details of the model's entry matter. If the entry sets `supports1m` to `false`, it doesn't qualify for the just-under-1-MB size. And since you use custom names, note that a model listed under another name needs `behavesAs`. Check your entry for Claude Opus 5.5 or Claude Sonnet 5.5 on both points if a large skill isn't accepted.